**The cost of skill scanning for large skills and plugins**

Skill scanning in Claude Desktop on third-party (3P) sends the text of a skill or plugin to a Claude model on the organization's own inference provider, and the organization pays that provider for scans. Each save starts a new scan. For a 1 MB skill or plugin, one scan can use several hundred thousand input tokens. In Claude Desktop 20.12914.0 or later, a longer plugin is scanned in parts, and each part takes at least one request.